The pending-call check detects a failed worker in a self-hosted Claude Managed Agents sandbox. When `session.status_idle` arrives with `stop_reason.type` `requires_action`, the client looks for an unanswered `agent.tool_use` or `agent.mcp_tool_use` event evaluated as `ask`, or an unanswered `agent.custom_tool_use` event. Finding none means that the worker failed the work item it claimed. A memory-store mount error is the typical cause, and it is logged only on the worker host.